`default_config.enabled` is the MCPToolset field that takes over from `tool_configuration.enabled`, a deprecated boolean of the `mcp-client-2025-04-04` MCP connector. The MCP connector is the beta Messages API feature that connects Claude to remote Model Context Protocol servers, and an MCPToolset is its tool-settings object in `tools`. A server formerly set to `tool_configuration.enabled: false` migrates to:

```json
{
  "type": "mcp_toolset",
  "mcp_server_name": "example-mcp",
  "default_config": {"enabled": false}
}
```